Rula, whose connector for finding mental health providers is listed on the Claude marketplace, claims that 95% of patients report making progress on the issues that brought them to Rula. The listing qualifies this figure by noting that results may vary based on the patient, provider, and individual patient conditions. The percentage is Rula's claim and describes what patients themselves report.